A single target of a Claude Tag bundle is addressed at `/v1/organizations/claude_tag/bundles/{bundle_id}/targets/{target_id}`. There, Anthropic's Rust SDK turns a `GET` into `BetaClaudeTagBundleTarget` with `retrieve(TargetRetrieveParams)` and a `DELETE` into `BetaClaudeTagDeletedBundleTarget` with `delete(TargetDeleteParams)`. Without the target ID, at `/v1/organizations/claude_tag/bundles/{bundle_id}/targets`, a `GET` gives `Page<BetaClaudeTagBundleTarget>` through `list(TargetListParams)` and a `POST` gives `BetaClaudeTagBundleTarget` through `create(TargetCreateParams)`. The beta accessor for all four is `client.beta().organization().claude_tag().bundles().targets()`.

```rust
// params is a TargetListParams
// awaiting returns Page<BetaClaudeTagBundleTarget>
client.beta().organization().claude_tag().bundles().targets().list(params).await
```